Race day has passed, and the developer for a city marathon wants the daily volunteer briefing to stop. She pictures tearing it down now and switching the same one back on next spring.

The briefing is a scheduled deployment in Claude Managed Agents, managed as an `anthropic_beta_deployment` in the Anthropic Terraform provider. That type calls a beta API. Running `terraform destroy` on it does stop the briefings, because it archives the deployment and that ends its schedule. The archive is permanent, though, so a destroy doesn't work as a pause. Next spring's briefing would need a new deployment.

The same thing happens indirectly if she destroys the `anthropic_beta_agent` behind it, since an agent's deployments are archived along with it. If a resource has deletion protection, which is on by default where it exists, the destroy stops with an error.